An estimate for a city council's meeting-minutes compiler includes half a day for "switching to the experimental API", because the developer assumes that very long Claude responses require a special header and different C# types.

That line item can be struck if the compiler runs on a Claude 4+ model. For those models, 128k output is native to the Claude API. The request needs no `output-128k-*` beta header, and the code has no reason to move from `client.Messages` to `client.Beta.Messages` or to adopt the `Anthropic.Models.Beta.Messages` namespace for this purpose.

In the Anthropic C# SDK, the remaining work is small: keep the non-beta `MessageCreateParams` from `Anthropic.Models.Messages`, set `MaxTokens = 128000`, and send the request by the streaming path.